`Betas` is the field on `anthropic.BetaMessageNewParams` in the Anthropic Go SDK that lists the betas a Claude API request uses, and its value has to match the context-management edit being sent. Compaction, configured with `BetaCompact20260112EditParam`, needs `compact-2026-01-12`. The two clearing edits, `BetaClearToolUses20250919EditParam` and `BetaClearThinking20251015EditParam`, need `context-management-2025-06-27`, not the compaction beta. All three edit types are beta features.

```go
// with BetaCompact20260112EditParam
Betas: []anthropic.AnthropicBeta{"compact-2026-01-12"},

// with BetaClearToolUses20250919EditParam or BetaClearThinking20251015EditParam
Betas: []anthropic.AnthropicBeta{"context-management-2025-06-27"},
```